The team behind a warehouse inventory bot wants staff to get a note each time one of several slow stock counts completes, plus normal chat replies the rest of the time.

Their counts run as async tools on the Claude Messages API: the application answers a call with `status: "running"` and sends the result later. Claude may write a report just before calling `wait`, the tool it uses to pause for results, and on some models that text can arrive as an empty `thinking` block. A tool that sends the user a message, such as `send_to_user`, gives the report another route.

Setup has two steps. First, declare the tool in `tools` on the first request, as with the wait tool. Second, tell Claude in the system prompt when to use it, for example:

```text
Use send_to_user to report on a call while another call is running.
When no call is running, reply in ordinary text.
```